A developer at a small recruiting firm has been asked whether Zoom's transcription service fits any of the audio work the team does, and she wants a quick map of typical uses before reading API docs. The `scribe` skill in the partner-built Zoom plugin, kept in the anthropics/knowledge-work-plugins repository, gives that map for Zoom AI Services Scribe, the service that turns uploaded or stored media into text. It names five high-level scenarios. The first is on-demand clip transcription after one upload, and the second is batch transcription of stored S3 call archives. Third comes a webhook-driven ETL pipeline that writes transcripts to your database or search index. The fourth is re-transcribing Zoom-managed recordings after exporting them to your own storage. The fifth covers offline compliance or QA workflows needing timestamps, channel separation, and speaker hints.